Comparing screens while writing an internal Console guide, two colleagues at an event-ticketing vendor notice that one of them has items the other lacks. Their company uses Claude Platform on AWS, the Anthropic-operated Claude API accessed through AWS, and they signed in with different roles.

Two items in the Claude Console that require the Admin role are the **Compliance** page and the **HIPAA compliance** card. The **Compliance** page is where the Compliance API is turned on; its toggle goes through the AWS gateway and needs an IAM action. The card sits on the Data retention page (`platform.claude.com/data-controls/retention`) and is for organizations with an active private offer. It can take a day or more to appear after the offer is accepted.

Their guide should carry a warning: once HIPAA readiness is enabled for an organization, the configuration is permanent, and an administrator can't disable it.